**Q: We've picked our therapeutic target. How would I ask Claude to find compounds that are known to hit it?**

This is target-based drug discovery, which means identifying validated compounds for a therapeutic target of interest, and the ChEMBL connector in Claude supports it through plain-language prompts. Name the target and state what you want filtered or ranked. Examples:

- "Find all approved kinase inhibitors that target EGFR with IC50 less than 100 nM"
- "What compounds have been tested against the BCL2 protein? Show me the most potent ones with their bioactivity data"
- "Search for GPCR agonists targeting the adenosine A2A receptor and show their mechanism of action"

The first prompt sets an activity cutoff, the second ranks by potency, and the third adds mechanism data.